**asset-comps: Level 1 same-target competitors**

The asset-comps skill in Anthropic's anthropics/life-sciences repository adds three research items for Level 1 same-target competitors, those in the top threat tier that share a target with the subject asset (the asset being compared). During the Research phase, the skill covers how the competitor's mechanism differs from the subject asset, a competitive threat assessment, and timeline risk, meaning who is ahead.